**Disabling thinking has always been my quick fix for token costs. Can I do that across all our Claude API calls?**

Not as a blanket change. Some current Claude models reject a `thinking` configuration that disables thinking, or one that sets a budget for it, and return a 400 error. A request meant to be cheaper would then fail outright.

Check which `thinking` settings each target model supports before changing anything. If the goal is less reasoning spend, the effort parameter is the intended lever on models that expose it, and where thinking is always on it is the main one. Validate a lower effort level on your eval, because it exchanges capability for cost.